A real-estate listing assistant on the Claude API has just had a history-rewriting bug patched, and the team lead asks what to run before calling it done. The model is Claude Sonnet 5.5, which has preserved thinking: `thinking` blocks are invalidated when history sent before them changes.

Measure in this order:

1. Run the pair diff, `prefix_diff.py`, on the first-break pair, the two requests where a conversation first diverged.
2. Once that pair shows no remaining edits, re-run the replay probe on the same slice of test conversations. Compare the share of conversations with a break, and the turn of the first break, against the previous kept state.
3. If a quality eval exists and the change is of a kind that affects behavior, re-run the eval too.

Running the probe earlier tells little, since drops persist while any edit remains on the pair.